# Pull request description: extend the desktop agent's `tools` array

**Summary.** Our Claude Opus 5.5 agent on the Claude API has so far declared only the computer use toolset. This change adds the bash tool, the text editor tool, the browser use tool and one custom tool for ticket lookups, and it tightens the computer entry.

**Before.** The entry was the minimal valid form, since `type` is the sole required parameter:

```json
{ "type": "computer_toolset_20260801" }
```

**After.** It now uses two of the three optional parameters:

```json
{
  "type": "computer_toolset_20260801",
  "configs": { "zoom": { "enabled": false } },
  "cache_control": { "type": "ephemeral" }
}
```

The `configs` line withholds the `zoom` member, which our container's capture service does not implement. The `cache_control` line sets a prompt caching breakpoint at the toolset definition. The third optional parameter, `allowed_callers`, is omitted. Its only legal value is `["direct"]`.

**New tools.** Bash, the text editor and the ticket tool need no special wiring. Extra tools are listed in the same `tools` array as computer use, and custom tool definitions are included in the same manner as Anthropic's.

**Browser use.** The browser use tool is declared in the same request for steps that remain inside webpages. Reviewers should check two consequences:

- The browser and computer toolsets run independently with separate coordinate frames, so the executor keeps their positions apart.
- Some member names, `screenshot` and `key` among them, exist in both toolsets. The dispatcher used to switch on `name` alone and now switches on the pair (`toolset_name`, `name`), sending blocks with `"toolset_name": "computer"` to the desktop.

**Testing.** A new unit test feeds the dispatcher a `screenshot` call from each toolset and asserts that different handlers run.